An account manager at a parts supplier is reviewing a problem report before it goes to an automotive customer. She wants to know which mistake is most likely to get it sent back. The defect has occurred before, and the draft proposes an action she recognizes from last time.

That repeated action is the thing to catch. The root-cause-capa skill in the Claude for Manufacturing plugin includes a reference on the 8D, the eight-discipline report that many customers contractually require. According to that reference, "Proposing the same action that already failed once is the single most predictable way for this document to be rejected." The remedy it gives applies to D7, the prevent-recurrence step: where the recurrence check found a prior CAPA (corrective and preventive action) that failed, D7 must address why the earlier fix did not hold. She should compare the draft's D7 with the earlier CAPA before sending it.